Access that you revoked can come back when self-hosted Claude Managed Agents rolls back to its pre-upgrade files. Sandboxes recover their former network reach unless an egress gateway enabled after the upgrade is enabled in the old files as well. A group's role or an allowed host that the new files disallow has to be deleted. Credentials changed during the upgrade or since need their new values. To keep one person from passing as someone else, copy the present value of `auth.issuers`.